**`failed` and `cancelled` statuses on an MCP task**

`failed` and `cancelled` are two ways a Model Context Protocol (MCP) server can end a task in its `tasks/get` response to Claude Code. With `failed`, Claude Code tells Claude the `message` of the top-level `error` object `{ code, message, data }`, which the tasks extension requires on a failed task. If that `message` is missing, Claude gets `statusMessage`, and if that is missing too, `Task failed`. With `cancelled`, Claude gets `statusMessage`, or else the text `Task was cancelled by the server`.